**Allowlist for MCP servers (self-hosted Claude Managed Agents)**

The allowlist for MCP servers holds the hosts that you approve for MCP connections on a self-hosted Claude Managed Agents server. To connect an MCP server, add that MCP server's host to the list. Using OAuth credentials calls for one more entry, the host of the token endpoint. The hosted service's MCP connector and Authenticate with vaults guides cover connecting the MCP server and storing its token.